**Q: With Nutrient PDF Editor, I assume Claude works on the PDF somewhere in the background and I don't see the document. Is that right?**

No. According to its listing in the Claude marketplace, the Nutrient PDF Editor plugin renders the Nutrient Web Viewer, which displays the PDF, inside your conversation with Claude. The listing states the purpose plainly: the viewer appears in the chat "so you and Claude share the same view." The document is therefore in front of you in the conversation itself, and you and Claude are looking at the same view of it while you highlight, fill forms, redact or review.